**Checking, testing and documenting each plugin component: a comparison**

Anthropic's plugin-dev plugin provides `/plugin-dev:create-plugin`, a workflow for creating Claude Code plugins. Its Phase 7 gives the user a verification checklist and a testing method per component type, and its Phase 8 has Claude review the README. The requirements differ by component.

**Skills** supply specialized knowledge. The checklist item is that they load when triggered, and the method is to ask questions built from the trigger phrases in their descriptions.

**User-invoked skills** are slash commands. They must appear in `/help` and execute correctly. The workflow suggests running `/plugin-name:skill-name` with various arguments.

**Agents** perform autonomous tasks and must trigger on appropriate scenarios. The user tests them by setting up situations that match the agent's examples.

**Hooks** are event-driven automation. Where a plugin has them, the user confirms that they activate on events, and `claude --debug` shows their execution. A hook plugin's README should also explain hook activation.

**MCP servers** integrate external services through the Model Context Protocol. If the plugin includes any, the check is that they connect, and `/mcp` verifies the servers and their tools. The README of an MCP plugin must document the required environment variables.

**Settings** are user configuration files. Where applicable, the user checks that they work, and the README provides configuration templates.

The checklist marks hooks, MCP servers and settings "if applicable". One documentation check holds whatever the components are: Claude verifies that the README has an overview, features, installation, prerequisites and usage.